With six weeks left, a candidate knows he struggles with two subjects and wants most of his practice there, without wasting time on topics his exam won't cover.

In MBE (Multistate Bar Examination) mode, the `bar-prep-questions` skill from the law-student plugin in Anthropic's claude-for-legal repository weights questions toward weak subjects, but only within the subjects actually tested on the student's exam. Claude learns the weak subjects from his profile at `~/.claude/plugins/config/claude-for-legal/law-student/CLAUDE.md`. The skill's example: if that file lists Evidence and Civ Pro as weak, 60% of questions come from those two.

The limit to tested subjects matters because the NextGen Bar Exam and the traditional UBE test materially different subjects, and the skill calls studying the wrong list the one mistake that isn't recoverable.